**Q: Chatty question, sorry: one site hands me monstrous links and another yields error text spread over several lines. Will those fit in a download event?**

Only within fixed bounds. The browser use tool (`browser_toolset_20260801`) in the Claude API restricts the string values in download entries, the items you add to `state_changes` in a `browser_state` block. Four fields share the rules: `download_id`, `url`, `path` and `error`. Each may run to 4,096 characters at most. None may include control characters, a group that covers newlines, or Unicode line or paragraph separators. `download_id` additionally can't be empty.

So bring an oversized `url` under 4,096 characters, and flatten the browser's error text to a single line before putting it in `error`.